A developer at a genealogy-research site is stubbing out client functions for an early-access capability before the team can call it. He wants each function labeled with its route and required access.

The capability is Dreams, a research preview feature; access must be requested. On Claude Models on Google Cloud (Anthropic managed) it has five IAM permissions:

| Permission | Route |
| --- | --- |
| `dreams.create` | `POST /v1/dreams` |
| `dreams.get` | `GET /v1/dreams/{dream_id}` |
| `dreams.list` | `GET /v1/dreams` |
| `dreams.archive` | `POST /v1/dreams/{dream_id}/archive` |
| `dreams.cancel` | `POST /v1/dreams/{dream_id}/cancel` |

Among the predefined roles, creating, archiving and canceling a dream need `roles/claude.user` or `roles/claude.admin`, while `roles/claude.viewer` holds only `dreams.get` and `dreams.list`. The set has no update or delete permission, so he writes five stubs and sends the access request.